**Worked example: a shared support mailbox in Claude**

Priya has folder-level delegation on her team's shared Outlook mailbox and has connected her work account to Claude through the Microsoft 365 connector.

She first asks Claude to find a customer's thread in the shared mailbox. No extra setup is needed. Mail.Read.Shared covers shared mailboxes with either full access or folder-level delegation, given standard admin consent and the delegate permissions already in Microsoft 365. Alongside it, the connector holds MailboxFolder.Read for folder structure, MailboxItem.Read for mailbox items and MailboxSettings.Read for settings like her timezone.

Next she looks for an old message of her own, and nothing comes back. A retention policy had moved it to the Online Archive mailbox, also known as the In-Place Archive, which search doesn't cover. Had it been in the Archive folder of her primary mailbox, it would have been in scope.

She then wants Claude to draft an email, but no write tools appear. Her admin confirms that a Microsoft Entra administrator consented to the updated permission set with write scopes, and that write tools are enabled in the connector configuration or granted to her by a role-based access policy. Priya then disconnects and reconnects Microsoft 365 in Customize > Connectors.

Her draft relies on Mail.ReadWrite, which also moves and labels messages, while sending or forwarding relies on Mail.Send. Write tools reject messages with attachments. The same consent set includes MailboxSettings.ReadWrite (categories, inbox rules, automatic replies), Calendars.ReadWrite (creating, updating, deleting and responding to events), Files.ReadWrite.All (OneDrive and SharePoint files and folders, with deletions sent to the recycle bin), and ChatMessage.Send, ChannelMessage.Send and Chat.Create for Teams.